A Jackson tree of Claude's answer is the end product of a raw-schema request in the Claude Java SDK. Structured outputs place schema-following JSON in the response's text content, so the code sends its `MessageCreateParams`, streams the content blocks, keeps the first text block and takes its string. Turning that string into a `JsonNode` is the job of `readTree` on a new `ObjectMapper`.

```java
import com.fasterxml.jackson.databind.JsonNode;
import com.fasterxml.jackson.databind.ObjectMapper;

String json = client.messages().create(createParams).content().stream()
    .flatMap(contentBlock -> contentBlock.text().stream())
    .findFirst().orElseThrow().text();

JsonNode result = new ObjectMapper().readTree(json);
IO.println(result);
```